# Worked example: which model does a new Claude Enterprise conversation start on?

Consider two members of a Claude Enterprise organization: Dana, on a built-in role, and Omar, on a custom role called Engineering.

**Stage 1: nothing configured.** Each new conversation begins on a default model, on every surface (place where members use Claude) that supports it. With no organization default set, Dana and Omar both start on Anthropic's default, which updates as models are released and retired.

**Stage 2: an organization default is chosen.** The Primary Owner picks a model. An Owner, or someone in a custom role with the Identity & Access permission, could have done the same. When Anthropic later releases a new model, the organization default doesn't move. It holds until someone changes it. If Dana opens a product in which the chosen model isn't available, that product falls back to Anthropic's recommendation.

**Stage 3: Dana switches.** The default doesn't lock her in. She selects a different model in one of her conversations, and that choice carries over to her next conversation.

**Stage 4: Engineering gets its own default.** A custom role can carry a default model, and it overrides the organization default for members of that role. Omar's default is now the Engineering role's model. Dana isn't a member of that role, so the change doesn't touch her.

**Stage 5: the organization default is changed.** An Owner selects a new organization default. Doing so resets the selections members had made for themselves, so Dana's pick from Stage 3 no longer carries forward and her next conversation opens on the new organization default.